Getting Claude Code metrics into Prometheus takes four environment variables exported before launching `claude`. Telemetry is switched on with `CLAUDE_CODE_ENABLE_TELEMETRY=1`; the exporter is chosen with `OTEL_METRICS_EXPORTER=otlp`; the protocol is `OTEL_EXPORTER_OTLP_PROTOCOL=grpc`; and the destination is `OTEL_EXPORTER_OTLP_ENDPOINT=http://localhost:4317`. A fifth applies only where authentication is required:

```bash
export OTEL_EXPORTER_OTLP_HEADERS="Authorization=Bearer your-token"
```

These settings form the OTLP exporter configuration given in the Claude Code ROI guide in the anthropics/claude-code-monitoring-guide repository.